The action-creator skill in Anthropic's email-agent demo (claude-agent-sdk-demos repository) gives Claude four rules for handlers, the functions that run when a user clicks an action button. Operations are always wrapped in try-catch and return meaningful errors. Success and failure messages are human-readable. `context.callAgent()` is used for intelligent processing, and `context.log()` serves debugging and an audit trail. The skill's template handles failure this way:

```typescript
} catch (error: any) {
  context.log(`Action failed: ${error}`, "error");
  return {
    success: false,
    message: `Failed: ${error.message}`
  };
}
```